**Which plugin content and installation setting apply after a marketplace move**

Once a Claude Desktop on 3P device syncs after its plugin marketplace has moved, users still have their plugins, but those plugins now run what the new source's `marketplace.json` catalog lists under the matching names. The new entry's `installationPreference` is the value in effect. This outcome depends on the move procedure: devices on version 3.6556.1 or later, unchanged marketplace and plugin names, and one configuration change that replaces the old `allowedPluginMarketplaces` entry with a new entry carrying `expectedName`.